A support operations lead is assembling plugins for his Claude Team organization. He found two open-source plugins he likes, one in a public repository on bitbucket.org and one on a Git server that its author hosts personally.

Organization sync, which distributes the plugins listed in a repository's `.claude-plugin/marketplace.json`, takes only the first. On Team and Enterprise plans, private sources are allowed in a few cases, tied to the marketplace's GitHub owner, the organization's GitHub Enterprise host, or the marketplace's GitLab host. Any other source must be a public repository on github.com, gitlab.com, or bitbucket.org, and organization sync fetches it without credentials.

Sources on hosts outside these rules are rejected, which rules out the author's personal server. He can list the Bitbucket plugin directly, as long as its source is of type `github`, `url`, or `git-subdir`.